# `saved conversation has changed`, about a Claude Code subagent

When `saved conversation has changed` appears in Claude Code and refers to a subagent, there are two ways forward. You can ask Claude to finish the task itself, or you can ask it to start a new subagent. The second option carries a condition: the new subagent must not be a fork. The guidance holds in the CLI, the Desktop app and cloud sessions.